**Q: How many tools does the Craft plugin for Claude have, and what areas do they cover?**

The Claude Marketplace listing for Craft, the "Notes & second brain" plugin, shows 24 tools. Grouped by the prefix in each tool name, they fall into eight areas:

- Blocks: 6 tools
- Markdown: 1 tool
- Collections: 1 tool
- Collection schemas: 3 tools
- Collection items: 4 tools
- Tasks: 4 tools
- Documents: 4 tools
- Folders: 1 tool

Blocks have the most tools of any single prefix. Each name joins an area to an action, as in `blocks_get`, `collectionSchema_update`, `tasks_add` and `folders_list`.